`anthropic.NewToolResultBlock` packages a tool's output for return to the Claude API in the Anthropic Go SDK. It is called as `anthropic.NewToolResultBlock(block.ID, string(b), false)`, where `block.ID` identifies the tool use block being answered and `b` is the marshaled output. The arguments for running the tool come from the `anthropic.ToolUseBlock`, by unmarshaling `variant.JSON.Input.Raw()` into a struct.

```go
switch variant := block.AsAny().(type) {
case anthropic.ToolUseBlock:
	var input struct {
		Location string `json:"location"`
	}
	if err := json.Unmarshal([]byte(variant.JSON.Input.Raw()), &input); err != nil {
		panic(err)
	}
	b, _ := json.Marshal(GetCoordinates(input.Location))
	toolResults = append(toolResults, anthropic.NewToolResultBlock(block.ID, string(b), false))
}
```